**Who sequences dependent steps among subagents?**

Some steps in a multi-agent job depend on others. A case-study picker, for instance, needs a researcher's list of prospect priorities before it can score relevance. Something has to decide that research comes first and carry the results across, while leaving the researching, picking and pricing to the specialists. In Claude Managed Agents, that role belongs to the coordinator: an agent created with a `multiagent` config of type `"coordinator"`, part of the `managed-agents-2026-04-01` beta.